**Questions an Estimator Might Ask About Claude for Manufacturing Setup**

*Our plant has no scheduled exports. Is setup over?*
No. The `onboarding` skill of Anthropic's Claude for Manufacturing plugin regards that as common and directs Claude to write an export request specification that IT can implement with no follow-up call. It names exact fields, types and units, format and encoding, file naming, landing path, cadence, each file's window, and the treatment of late or corrected records.

*Why ask for a report and not system access?*
The skill's interview guide holds that IT will schedule a report far more willingly than it will issue credentials, which frequently makes the specification the build's fastest path to data. The same document turns a manually dragged-in file into a scheduled one.

*How does our machine list get in?*
The maintenance export specification requests an asset register, `cmms_assets_<YYYY-MM-DD>.csv`, as a second file. It holds `asset_id`, `asset_name`, `work_center`, `cell`, `make`, `model` and `install_date`, and a weekly export is enough.

*Will I still be asked about machines?*
Yes, though most of it is confirm-or-correct if a routing export or asset register already came in. Each machine class is recorded with its work centers, cell, setup hours and tool-change minutes, and the `quote-build` skill's hours ladder draws on this when a part lacks a current routing. Every figure is marked `measured` or `assumed`. Assumed figures are used, but they are named whenever they drive a variance.

*Who decides what counts as a variance?*
The plant does. The interview asks how far apart two estimates of one operation can be before a flag is raised; deferring applies a 15% default labelled as not plant-set. It also asks for a stale interval, in days, past which a cost or an actual is no longer trusted.